A computational chemist's analysis has outgrown her laptop. She wants the heavy job to run on the university's cluster without hand-writing the scheduler header, while the cluster's administrators want a say in which machines her group's tools can touch.

Claude Science covers both. From inside a session, the agent can dispatch jobs to three kinds of target: an SSH host, a SLURM cluster, or a serverless GPU account that the user supplies. For SLURM, the batch directives are written automatically.

The administrators' control comes from the human-approval broker, the mechanism in Claude Science that gates actions such as code execution and file access. Dispatch targets pass through that same broker, which, Anthropic says, lets Research IT restrict which hosts a group's install is permitted to reach.